Two developers at a bicycle-repair booking service disagree in a pull request. One insists that a request setting in their Claude API integration now has a different default, and the other remembers no such change. Each of them is arguing from memory, and neither can say when the change would have happened.

Claude Platform keeps a dated history of its changes on the Release Notes page:

```
https://platform.claude.com/docs/en/release-notes/overview.md
```

Its entries record when a model, feature, parameter or default was added or changed, each with a date. The pair can read the recent entries, look for the parameter in question, and compare the date of any matching entry with the date their code was last touched. Because the URL ends in `.md`, fetching it returns Markdown that they can quote in the review thread.